# Decision Guide: Should This MCP Tool Return a Task?

With the MCP Tasks extension, a Model Context Protocol server can hand the client a durable task handle in place of blocking until the work is done. The client then polls for progress, supplies input if asked, and fetches the final result, including after a reconnect. A yes to any of these questions suggests that a task fits.

**Does the operation run for minutes or hours?** CI pipelines, batch data processing and model training jobs are typical candidates.

**Does it work through many items?** Bulk imports and mass updates suit tasks when partial progress is meaningful, because a task's status messages can report how far the work has advanced.

**Does it pause for a person?** Approval gates, review steps and any operation that waits for user confirmation are human-in-the-loop workflows. The task moves to the `input_required` status, and the client presents the request.

**Does the server wrap a system that already issues job IDs?** Cloud deployments, async APIs and queued work follow this model. The server returns a task when it creates the job, and it resolves the task when the job completes.

**Will clients lose their connection?** Mobile clients, intermittent networks and other environments that drop connections benefit because task IDs survive disconnects. A client that disconnects or restarts resumes polling with the ID it already received.

Consider a tool that imports customer records, called from a phone app. It processes many items, takes several minutes and runs over a network that may drop, so three of the questions point to a task. A tool on the same server that looks up one record and answers at once matches none of them, and the server can return its ordinary result.